**Briefing: Conditional Content in the Study Intervention Section**

**Background.** FDA-Clinical-Protocol-Template.md is an asset of the clinical-trial-protocol skill, part of the healthcare plugin in Anthropic's GitHub repository anthropics/healthcare. It offers a suggested format for NIH-funded Phase 2 and 3 trials run under an Investigational New Drug (IND) or Investigational Device Exemption (IDE) application. Its Section 6, Study Intervention, contains 6.1.1 Study Intervention Description, 6.1.2 Dosing and Administration, and 6.2.1 Acquisition and accountability. Several instructions in the first two apply only to trials with particular features.

**Non-significant risk devices.** A device study under an IDE that is determined to be non-significant risk, with only abbreviated IDE requirements applying, needs its justification written in 6.1.1.

**Indications not approved or cleared.** When a device lacks approval or clearance for the indications that the protocol is designed to investigate, 6.1.1 says the protocol should be accompanied by a summary or report of test validation studies.

**Treatment past progression.** Section 6.1.2 asks for the starting dose and schedule of the intervention and control product, including the maximum and minimum duration for continuing participants. Some oncology trials for participants with no available therapeutic alternatives keep giving the intervention after disease progression. For those trials, the template suggests considering alternative designs that allow rollover to a continued treatment arm, with appropriate instructions for implementation.

**Dose escalation.** Where applicable, 6.1.2 wants the escalation scheme and regimen expressed as exact doses rather than percentages. It also asks for any minimum period before a move to the next higher dose or dose range, and for the escalation criteria. The protocol should specify whether a participant who is responding positively would progress to still higher doses.